# Worked example: varying effort across turns on Claude Sonnet 5.5

A developer builds a ticket-triage agent on the Claude API with Claude Sonnet 5.5. The conversation starts with thinking off, through `thinking: {"type": "between_tools"}`, and with `output_config.effort` at `high`. The plan is to drop to `low` for routine follow-up turns.

**First attempt.** The turn that lowers effort fails with a 400 error. The `messages.N` prefix gives the position of the message that set the new level:

```text
messages.N: output_config.effort 'low' differs from the 'high' in effect before it; effort cannot change when thinking is disabled on this model. Use effort 'high', or enable thinking.
```

Both levels are within the `high` or below range, so the change itself is what the API refuses.

**Second attempt.** Taking "enable thinking" literally, the developer sends `thinking: {"type": "enabled"}`. That value requests extended thinking, which Claude 4.7 and later models don't support, and the result is another 400 `invalid_request_error`:

```text
"thinking.type.enabled" is not supported for this model. Use "thinking.type.adaptive" and "output_config.effort" to control thinking behavior.
```

**Working version.** Adaptive thinking allows effort to change between turns and permits levels above `high`:

```json
{
  "thinking": {"type": "adaptive"},
  "output_config": {"effort": "high"}
}
```

Removing the `thinking` field altogether (`Thinking` in the C# and Go SDKs) is an equally valid fix.

**The other route.** Had the developer preferred to keep thinking off, the agent would need one fixed effort level, `high` or below, from the first turn to the last. The same choice applies to any Claude model that limits effort under `"disabled"` or `"between_tools"`.